**Can any of my customers pay for their own Claude usage in my app?**

*We'd like users of our product to cover their Claude API usage themselves. Does any Claude account work?*

No. Linked billing, the beta feature of Claude Platform OAuth that lets a customer pay for your product's Claude usage through their own Claude organization, works only when that organization pays Anthropic directly for API usage. Prepaid credits and invoiced billing both count as paying directly.

Two kinds of organization are excluded: those billed through a cloud marketplace (AWS, Google Cloud, or Azure), and those with only a Claude subscription and no Claude API access of their own. To serve such customers, send their requests as ones that you pay for.